**Does the forward proxy address for a Docker Compose MCP tunnel go in `.env` or somewhere else? Claude Enterprise.**

It goes in `docker-compose.yaml`, as an `HTTPS_PROXY` line under `environment` on two services. `tunnel-client` already has an `environment` key, so add the line to the existing one. `setup` needs an `environment` key added first.

```yaml
  tunnel-client:
    environment:
      # existing entries stay
      HTTPS_PROXY: http://proxy.example.corp:3128
  setup:
    environment:
      HTTPS_PROXY: http://proxy.example.corp:3128
```

One exception applies: if you deleted the `setup` service in order to use your own server certificate, skip it and change only `tunnel-client`. The address must begin with `http://`.